# Annotated Code: A Component View Client with HD in the Zoom Meeting SDK for Web

The listing combines the Component View quick start with the HD settings from the Meeting SDK web reference in the Zoom plugin for Claude (anthropics/knowledge-work-plugins). Component View is the SDK's set of embeddable UI components.

```javascript
import ZoomMtgEmbedded from '@zoom/meetingsdk/embedded';

const sabAvailable = typeof SharedArrayBuffer === 'function';
if (!sabAvailable) {
  console.warn('HD features require SharedArrayBuffer');
}

const client = ZoomMtgEmbedded.createClient();

await client.init({
  zoomAppRoot: document.getElementById('meetingSDKElement'),
  language: 'en-US',
  enableHD: true,
  enableFullHD: true,
});

await client.join({
  sdkKey: SDK_KEY,
  signature: signature,
  meetingNumber: meetingNumber,
  userName: 'User',
  password: password,
});
```

**The check.** Without SharedArrayBuffer, 720p video, gallery view and virtual background are unavailable. A warning here points to the server, which should send the COOP/COEP headers `Cross-Origin-Opener-Policy: same-origin` and `Cross-Origin-Embedder-Policy: require-corp`.

**The `init` call.** After `ZoomMtgEmbedded.createClient()` returns a client, `init` receives a DOM element as `zoomAppRoot` and the language `'en-US'`. The `enableHD` option turns on 720p and is true by default from SDK 2.8.0 onward. The `enableFullHD` option turns on 1080p for webinar attendees, from SDK 2.9.0 onward.

**The `join` call.** It runs after `init` and takes `sdkKey`, `signature`, `meetingNumber`, `userName` and `password`.

**What the code cannot do.** Setting the options is not sufficient for 720p, which has four requirements. The account holder contacts Zoom Support to enable it on the account and switches on "Group HD" in Zoom profile settings. SharedArrayBuffer must be available through the COOP/COEP headers. Finally, the internet connection must be solid and CPU usage low.